Checking on past runs of scheduled agent work is possible on Claude Platform, because the resource behind that work keeps a history of them. That resource is the scheduled deployment in Claude Managed Agents. A team that declares a deployment in its repository and creates it with `ant apply`, which needs `ant` CLI version 1.30.0 or later, can turn to the deployment's run history to review its runs.